Compiling an Anthropic Java SDK example on a JDK older than 25 takes two changes: wrap its statements in a class with `public static void main(String[] args)`, and print through `System.out.println(...)` wherever `IO.println(...)` appears. The Claude API calls stay untouched. These edits are needed because the examples follow this shape:

```java
void main() {
    IO.println("Hello, Claude");
}
```

A file written this way, with a bare `void main()` and `IO.println()` output, is a JDK 25 compact source file.